Deploying a Claude Enterprise MCP tunnel through Docker, Helm or Argo CD gives no confirmation that the artifacts carry valid signatures, since none of those tools looks at them. Whoever installs or upgrades the tunnel has to do that verification beforehand, each time. The signatures to check are the ones Anthropic's release workflow puts on the Helm chart and on two images: `tunnel-client` and the proxy image, `tunnel-gateway`.